A production supervisor is about to share the plant's setup summary with a new planner and wonders whether the hourly labor figure will be visible. In the Claude for Manufacturing plugin, the onboarding skill's config profile contract says the setup summary and the config profile page show commercial rates by state, never by value. The planner would see lines such as "Labor rate: confirmed, given by Pat Doyle on 2026-10-02", "Burden rate: set in environment" or "Downtime cost per hour: not set". A confirmed rate names who gave it and when, but not the number.

One exception applies. A placeholder, a stand-in value recorded with its assumption and marked not confirmed, may show its value on these pages. The reason given is that a placeholder is not the plant's real number, so showing it does not reveal the actual rate.